A solo developer is about to release a Spanish flashcard app on iOS. He has scrambled his Claude key inside the binary because he doesn't want to maintain a server just to hide it.

Scrambling won't help, since anyone can extract a key from a shipped app. App Attest authentication removes the key entirely. It is available in Claude for Foundation Models, the beta Swift package for Apple's Foundation Models framework on the OS 27 betas. Each installation uses Apple's App Attest service to prove it is a genuine, unmodified build of the app he registered. Anthropic then gives that device a short-lived access token, and usage is billed to his workspace. No API key ships, and he runs no proxy.

```swift
ClaudeLanguageModel(
  name: .sonnet5,
  auth: .appAttest(clientID: "clid_...")
)
```

The client ID comes from the app integration he creates in the Claude Console; `.sonnet5` selects Claude Sonnet 5.